# One command, three outcomes: destroying Claude Tag resources

Anthropic's Terraform provider has three Claude Tag resources, and destroying each has a different consequence. The Claude Tag API behind them is a beta open to Claude Enterprise organizations only.

**Channel, `anthropic_beta_claude_tag_slack_channel`.** Destruction is permanent here. The Slack channel is removed from Claude Tag, its sessions and memory go with it, and the step can't be undone.

**Workspace, `anthropic_beta_claude_tag_slack_workspace`.** Terraform stops managing the Slack workspace, and the settings stay as they were.

**Bundle target, `anthropic_beta_claude_tag_bundle_target`.** This resource attaches a Bundle to a channel or workspace, and destroying it detaches the Bundle.

A team that is retiring a configuration may want the opposite of these defaults.

To wipe a workspace's settings, empty them in an apply before the destroy:

```hcl
resource "anthropic_beta_claude_tag_slack_workspace" "retiring" {
  id       = "slws_..."
  settings = {}
}
```

The `slws_...` value stands for the workspace's Claude Tag ID. This apply clears `enabled`, `instructions`, `model`, `environment_id` and `guest_policy`, and two cautions come with it. It can turn Claude on or off across the whole workspace. It also fails when the workspace is on a restricted runner pool.

To leave a channel or a Bundle target in place, take it out of Terraform's management without destroying it. A `removed` block does this. The alternative is `terraform state rm`, run before the resource block is deleted. The channel's `deletion_protection` argument, which makes plans that destroy the channel fail while it's `true`, stands in the way of neither method.